Four things that can happen to a vault credential are reported by webhooks in the Claude API, a beta feature: creation, archiving, deletion and a failed refresh. To learn that a refresh failed, a webhook handler checks whether the payload's `data.type` equals `vault_credential.refresh_failed`. The other three cases are named `vault_credential.created`, `vault_credential.archived` and `vault_credential.deleted`. These credential events are separate from the events about the vault itself, which begin with `vault.` and cover only creation, archiving and deletion.